Kwame reruns his Claude Code plugin's tests many times a day. He notices that his output ends with a web link while a colleague's shows only a file path, and he'd rather keep these scratch results on his own machine.

After a suite finishes, `claude plugin eval` (Claude Code v2.1.269 or later) prints where the report went. The `Report:` line gives a local path inside the plugin, in the form `evals/results/<timestamp>/report.html`. A `Published:` line with a claude.ai URL appears only when the account can publish reports, which can explain the difference between the two outputs. Without a `Published:` line, the `Report:` path is the one to open.

To keep the report local, Kwame passes `--no-publish` on the next run:

```bash
claude plugin eval . --no-publish
```